**One audit trail across chats, Cowork, and Claude Code**

A single audit trail that ties each session to an individual user can span Claude chats, Claude Code used through the CLI or Claude Desktop, and Claude Cowork used through Claude, Claude Desktop, or Claude Mobile. An organization already streaming Cowork events with OpenTelemetry monitoring (Team and Enterprise plans) does not have to give that up, since the two operate side by side. That cross-product trail comes from the Compliance API.